A grocery co-op's developer assumed a Claude feature had to be closed off at both ends to count as restricted. He has two: minutes generated after member meetings, and a store search where shoppers describe what they want.

Limiting one side is enough to make an offering non-promptable, the category for products that reliably limit the instructions to Claude, the output from Claude, or both. The classification matters when serving end customers with Enterprise Frontier Safeguards (EFS) or, on certain models, zero data retention (ZDR).

A meeting recap limits only the instructions: the developer writes them, and people get a summary. A shopping assistant limits only the output: people ask in their own words but get only the developer's listings. The co-op's minutes match the first pattern and its search matches the second. In both, the product has to enforce the limit, since a system prompt alone doesn't qualify.